**Email-agent demo: how do I look up action definitions, and where do the actions the agent creates go?**

`ActionsManager` has four small TypeScript methods for this in the Actions Specification (v2) of the email-agent demo (anthropics/claude-agent-sdk-demos). Templates are the reusable definitions, and instances are the parameter-filled actions that the agent creates during a conversation.

```typescript
getTemplate(id: string): ActionTemplate | undefined
getAllTemplates(): ActionTemplate[]
registerInstance(instance: ActionInstance): void
getInstance(instanceId: string): ActionInstance | undefined
```

`getTemplate(id)` gives you one template's config, and `getAllTemplates()` gives you every loaded config. `registerInstance(instance)` stores an agent-created instance under its `instanceId`, and `getInstance(instanceId)` fetches it again. The two single lookups return `undefined` when nothing matches the ID, so handle that case.